**Where extra sandbox entries come from**

The paths and domains that limit a sandboxed command in Claude Code include more than what is written in the `sandbox` block. The `denyRead` list gains entries from `Read` deny rules. The `allowWrite` and `denyWrite` lists gain them from `Edit` allow and deny rules respectively, and the `network` domain lists from `WebFetch(domain:...)` allow and deny rules. Claude Code takes all of these from the permission rules in settings.